**`mcp_servers` with a tunneled server in the Messages API**

The `mcp_servers` array of the Claude Messages API takes a tunneled Model Context Protocol (MCP) server's URL just as it takes any other remote MCP server. Both the request body and the `anthropic-beta` header use the standard MCP connector format, for example with the `mcp-client-2025-11-20` beta. The `url` is the only tunnel-specific value. MCP tunnels on Claude Platform are in research preview, and the Tunnels API has a separate beta, `mcp-tunnels-2026-06-22`.